HTTP `503` is one of the results that a channel removal request can get from the Claude Tag API, which is in beta for Claude Enterprise organizations only. A removal usually needs Claude off in the Slack channel, so the API reads settings to check whether Claude is on. It answers `503` when it can't read those settings. Nothing has been removed at that point, and the fix is to send the request again.